**We'd like command-line work on our self-hosted Claude Managed Agents server to happen under each person's company account. Is that something developers can switch on themselves?**

Not alone. The feature is terminal login: developers sign in through your OpenID Connect identity provider and then use the `ant` CLI under their own identity. It takes four steps, divided evenly.

The administrator goes first:

1. Register a native ("public") application in the identity provider.
2. Add that application to the provider's issuer entry in the server's settings file, then restart the servers.

Each developer then finishes:

3. Log in with `./cma-server-admin login https://cma.example.com`.
4. Point `ant` at the server with `export ANTHROPIC_BASE_URL=https://cma.example.com`.

Step 4 can't be skipped, because without the variable `ant` can send requests and their secrets to `api.anthropic.com`.